**Flat-format bootstrap response for Claude Desktop: an example**

A flat-format bootstrap response puts Claude Desktop's managed-configuration key names at the top level of the JSON object that an organization's bootstrap server returns for a user. This one selects a gateway provider, lists two models, adds an SSE MCP server, allows two egress host entries, and attaches OpenTelemetry attributes. For devices before Claude Desktop 19.28495.0, use the earlier name of any key that has one.

```json
{
  "inferenceProvider": "gateway",
  "inferenceGatewayBaseUrl": "https://llm-gateway.example.corp",
  "inferenceCredentialKind": "interactive",
  "inferenceModels": ["claude-opus-5", "claude-sonnet-5"],
  "managedMcpServers": [{ "name": "internal-tools", "url": "https://mcp.example.corp/sse", "transport": "sse" }],
  "allowedEgressHosts": ["*.example.corp", "pypi.org"],
  "otlpResourceAttributes": { "user.email": "alice@example.corp", "team": "trading" },
  "expiresAt": 1778700000
}
```